**Can every Claude Code tool be removed with a deny rule? I'm locking down my setup and assumed so.**

Every tool but one can. A deny rule that names only the tool, such as `Bash`, removes it from Claude's context, and this bare-name removal applies to all tools except `EndConversation`. That tool gets special treatment in two ways. A deny rule can't remove `EndConversation` while any other tool remains, and an ask rule, which normally prompts for confirmation when Claude tries to use a tool, never prompts for it. Expect `EndConversation` to stay available in your locked-down setup as long as Claude still has at least one other tool.